MCP servers built on older releases of the Java MCP SDK, specifically 0.17.0 and anything before it, can refuse Claude Code's elicitation capability. The rejection comes from the server's side. Claude Code reports it in a message that includes the affected SDK versions: `This server (Java MCP SDK 0.17.0 or older) rejected Claude Code's elicitation capability`.